**Q: Surely `low` effort on a new model is a downgrade from the previous version running at its normal setting?**

Not always. Anthropic compared two Fable versions on 463 problems from its SWE-bench Pro subset, those whose reference solutions also pass with no network access. Claude Fable 5.2 at `low` effort solved 94.6% of them for $0.39 USD per solved task. Claude Fable 5.1 at its default effort, `high`, solved 92.4% in a single run for $1.17 USD per solved task. The newer model solved more for about a third of the cost.

That result is from coding problems, and the scores are not comparable to the public leaderboard. Check Fable 5.2's data retention requirements, then sweep its effort levels on your own tasks.